An instructor at a coding bootcamp is writing a lesson in which students build an agent that sorts library catalog records in a hosted container. A student asks whether eligibility under HIPAA, the US health-information law, depends on which part of the agent product is used, and the instructor wants an exact answer for the handout.

It does not depend on the part. The lesson uses Claude Managed Agents, a beta product, and Managed Agents is not eligible for HIPAA. The status applies to all Managed Agents sub-features, including cloud sandboxes, the isolated Linux containers configured by `type: cloud` environments. The applicable endpoints are `/v1/agents`, `/v1/sessions`, and `/v1/environments`.

The handout should keep this separate from zero data retention (ZDR). Managed Agents is not eligible for ZDR either, with an exception for self-hosted Managed Agents under Legacy ZDR. That exception concerns ZDR only.